**Q: I reloaded plugins, then called `supportedAgents()`, and the new subagent isn't in there. Did the reload fail?**

The `supportedAgents()` result can't tell you. In the TypeScript Agent SDK, that method keeps returning the list captured when the session was initialized, even after a plugin reload. The set of subagents after a reload is in the `agents` field of the `reloadPlugins()` response, in the same shape that `supportedAgents()` uses:

```typescript
// q is the Query object that query() returned
const result = await q.reloadPlugins();
const currentAgents = result.agents;
```

To check for loading problems, read `result.error_count`, the number of errors from loading plugins.